# Briefing: Get Chat Project Usage in the Claude API

The Claude API's organization analytics reference, which is part of the beta API documentation on platform.claude.com, has a page titled "Apps". That page documents an endpoint named Get Chat Project Usage.

**Method and path.** The endpoint is called with the HTTP method GET:

```
GET /v1/organizations/analytics/apps/chat/projects
```

**What it returns.** Get Chat Project Usage reports activity broken down by project. Anthropic's one-line description reads: "Get per-project activity for a given day, with cursor-based pagination."

**Time scope.** The period covered is a given day, so the activity in a response belongs to that day.

**How results are delivered.** The endpoint paginates with cursors. Pagination means that a long result set is split into pages rather than sent in one response. In cursor-based pagination, a cursor is a marker of position in the results, and a client uses it to continue from where the previous page ended.

**Status and location.** The endpoint is documented under the beta section of the API reference, at `https://platform.claude.com/docs/en/api/beta/organization/analytics/apps`.